**A model-row list that project files cannot set in Claude Code**

Rows placed in `.claude/settings.json` or `.claude/settings.local.json` have no effect for one particular Claude Code key, which is read only from managed settings, the `--settings` flag, or user settings. If more than one of those three defines it, the highest-ranked one wins outright, and rows from the others are not blended in. That key is `modelPicker`, an ordered row list with a replace flag, available from Claude Code v2.1.242 onward.